Priya has written a Python MCP server that exposes a few tools for her team's recipe database. Each time she wants to know whether a tool works, she launches the whole chat application, types a prompt and hopes the right tool gets called. The round trip is slow, and a failure could come from anywhere.

The MCP Inspector fits this problem. It comes built into the Python MCP SDK and runs in the browser, letting her debug and test the server in real time without connecting it to a full application. With her Python environment activated, she runs:

```bash
mcp dev mcp_server.py
```

She opens the local URL it gives her, connects to the server and runs each tool directly. The command now starts version 2 of the inspector, which needs Node.js 22.19 or later.